**`input_examples` in a Claude API tool definition**

`input_examples` is a field that you can add to a tool definition in the Claude API. It takes an array of example input objects, and each object must be valid against the tool's `input_schema`, the JSON Schema for its parameters. The field is worth considering for complex tools: those with nested objects, optional parameters or format-sensitive inputs. Here, `unit` is optional, so one example includes it and one omits it:

```json
{
  "name": "get_weather",
  "description": "Get the current weather in a given location",
  "input_schema": {
    "type": "object",
    "properties": {
      "location": { "type": "string" },
      "unit": { "type": "string", "enum": ["celsius", "fahrenheit"] }
    },
    "required": ["location"]
  },
  "input_examples": [
    { "location": "San Francisco, CA", "unit": "celsius" },
    { "location": "San Francisco, CA" }
  ]
}
```